The Claude Cookbook's context engineering baseline (March 20, 2026) ran a research agent with no context management on a 1M-token window, the size that Claude Sonnet 4.6 and Claude Opus 4.6 offer. By the end of that run, each turn carried hundreds of thousands of tokens of file contents. Most of that material consisted of documents the agent had already processed and captured in notes, yet the full text remained in the context window.